An organization gets 1 TB of total storage in the Claude Files API, and an upload persists there until someone deletes it or its optional expiry is reached. An application that has finished with a document can remove it explicitly. With Anthropic's TypeScript SDK (0.119.0 or later, no beta header) and an `Anthropic` instance named `client`, that is one line:

```typescript
await client.files.delete("file_011CNha8iCJcU1wXNR6q4V8w");
```

The string is the ID of the file to remove, and the method is `client.files.delete`. An expiry should not be treated as a guaranteed-deletion control. Neither Amazon Bedrock nor Google Vertex AI has the Files API.